A new platform engineer is asked to explain why his company's Claude Code setup has an extra security plugin when company policy worked fine without one in the past.

The reason is function hooks. They give every Claude Code plugin a say on every event, in chain order. Plugins a person installs land in the user tier, which sits beneath the organization's prepend tier and above its append tier. Before function hooks, some of what an organization sets was never within reach of a person's plugin: its classic hooks, managed CLAUDE.md and rules, settings, MCP allowlist, and the deny rules and permission prompts in force on its machines. The sec-default mod, which ships inside Claude Code, takes the outermost seat and keeps exactly those things out of the user tier's reach.